A greeting-card generator shows customers only the finished verse, so its developer hides Claude's thinking. Soon the error tracker fills with "empty payload" warnings, raised by a check that expects every streamed piece to contain characters.

Those events are normal. When the Claude API's thinking `display` value is `"omitted"`, a streamed `thinking` block still sends one or more `thinking_delta` events, and the `thinking` string is empty in all of them:

```json
{
  "type": "content_block_delta",
  "index": 0,
  "delta": { "type": "thinking_delta", "thinking": "" }
}
```

The check should accept an empty string for this delta type, and the interface has nothing to draw for it. The block still finishes with a `signature_delta`, whose `signature` stays with the block. If the product later wants readable reasoning, `display: "summarized"` is the value under which `thinking_delta` events carry a summary.